The Carbon Arc MCP Server provides ten tools, according to its listing in the Claude marketplace. In alphabetical order they are `data_library`, `framework_to_insight`, `get_entities_from_insight`, `get_filter_options`, `get_insights_from_entity`, `ontology`, `search_docs`, `search_entities`, `search_insights` and `text_to_insight`. Carbon Arc describes the server that offers them as a data infrastructure layer providing access to proprietary data.